`starting_at` on the request and `date` on the response both refer to the reported day in the Claude Code Analytics API, but they use different formats. The request parameter is a required string holding a UTC date as YYYY-MM-DD, and the call returns metrics for that single day only. Each returned record then states its `date` as an RFC 3339 UTC timestamp, for example `2025-09-08T00:00:00Z`. The call needs Admin API credentials:

```bash
curl "https://api.anthropic.com/v1/organizations/usage_report/claude_code?\
starting_at=2025-09-08" \
  -H "anthropic-version: 2026-10-21" \
  -H "x-api-key: $ANTHROPIC_ADMIN_KEY"
```